# Design note: one service for sessions with and without async tools

**Context.** Our service answers tool calls for Claude Managed Agents (beta) sessions that other teams create. Some of those sessions enable async tools, under which the agent runs calls from short scripts and continues working in the meantime. The setting is fixed at creation, and our code has no say in it.

**Choosing a strategy per session.** The session response carries `async_tools` (`asyncTools` in Java and PHP, `AsyncTools` in C# and Go). We read it to pick how we answer calls. With `session` holding the response in the Python SDK:

```python
print(session.id, session.async_tools.type)  # sesn_01... enabled
```

The parser must not crash on the unfamiliar. If `async_tools` holds a `type` value or a field that we don't know, we tolerate it.

**Worker upgrade.** Part of our fleet serves calls through `EnvironmentWorker`, and part through the session tool runner. Both have to be on the latest version before they touch an async tools session. The number of calls that run simultaneously is governed by their `max_concurrent_calls` option, spelled `maxConcurrentCalls` in TypeScript and `MaxConcurrentCalls` in Go.

**Result bookkeeping.** We can't attribute results by call ID. Each call has no more than one result event on the stream of the thread that made it. A custom tool result seen before we sent ours belongs to someone else; one seen afterward has an author that the ID doesn't reveal.

**Approval screen.** Reviewers who confirm `bash` calls get a notice that the shell's state may shift while the call awaits their decision, because the agent's other work is not held back by the pending approval.